**Two servers asked, two blocks up front**

When the API queries two remote Model Context Protocol (MCP) servers for their tools during one Messages API response, that response opens with two extra blocks, one per server. This happens if the request sent the MCP connector beta header `mcp-client-2026-09-15` or `mcp-client-2026-11-21`. The `mcp_server_name` field tells the blocks apart, and every item in `tools` gives a `name`, a `description` and an `input_schema`. The block type is `mcp_tool_listing`. With a `response` from the Python SDK's `client.beta.messages.create`:

```python
for block in response.content:
    if block.type == "mcp_tool_listing":
        print(block.mcp_server_name, [tool.name for tool in block.tools])
```